`input_json_delta` and `text_delta` are two delta types found on `content_block_delta` events inside a streaming beta tool runner in the Claude TypeScript SDK (`@anthropic-ai/sdk`). A `text_delta` holds reply text in `event.delta.text`. An `input_json_delta` holds a fragment of tool input in `event.delta.partial_json`, and it arrives immediately when the tool sets `eager_input_streaming: true`. In the code, `messageStream` is one stream yielded by the runner.

```typescript
for await (const event of messageStream) {
  if (event.type !== "content_block_delta") continue;
  if (event.delta.type === "text_delta") process.stdout.write(event.delta.text);
  if (event.delta.type === "input_json_delta") process.stdout.write(event.delta.partial_json);
}
```